**Runbook: adding a second platform to a Claude Fable 5.2 service**

Use these steps when a service that calls Claude Fable 5.2 on one platform must also run on another.

1. **Confirm that the target offers the model.** Claude Fable 5.2 is available on the Claude API, Amazon Bedrock (bedrock-runtime), Microsoft Foundry, Claude Platform on AWS, and Claude Models on Google Cloud in both its Google managed and Anthropic managed forms.

2. **Set the model ID.** Five of those six use the same string. Amazon Bedrock (bedrock-runtime) is the exception. In the shell files below, `MODEL_ID` is the service's own variable.

   ```bash
   # bedrock-runtime.env
   MODEL_ID="global.anthropic.claude-fable-5-2"

   # every other platform, including Claude Platform on AWS
   MODEL_ID="claude-fable-5-2"
   ```

   Check which AWS offering the account uses. Claude Platform on AWS takes the short ID, and only Amazon Bedrock takes the `global.anthropic.` prefix.

3. **Copy the size and format checks.** Claude Fable 5.2 has a context window of 1M tokens and a maximum output of 128K tokens, which is the synchronous Messages API limit. It reads text and images, and it returns text.

4. **Record the lifecycle dates.** The release date was November 9, 2026, and the status is Active (latest). Retirement is listed as not sooner than November 9, 2027, which is an earliest date rather than a scheduled shutdown.

5. **Record the knowledge dates separately.** Both the training data cutoff and the reliable knowledge cutoff (the date through which knowledge is most extensive and reliable) are June 2026 for Claude Fable 5.2, months before its release. For comparison, the reliable cutoff is October 2026 for Claude Opus 5.6 and Claude Sonnet 5.6, and June 2026 for Claude Haiku 5.5.